Inside a large catering company, a menu-ideas agent behaves differently from the copy its developer tried in a personal organization. The configuration is identical, with three food magazines approved for search, but only one magazine ever appears.

Organization-level web search settings, found on the Capabilities page of the Claude Console, also govern `web_search` in Claude Managed Agents sessions (beta header `managed-agents-2026-04-01`). If the organization restricts search domains, the agent gets only the results permitted by both those restrictions and its own per-tool `allowed_domains` or `blocked_domains` list. Listing a magazine on the agent cannot bring back a site the organization excludes, so the Capabilities page is where the change has to be made.

The same page lets an administrator disable web search altogether. In that case each `web_search` call returns an error result to the agent, and the session continues rather than ending.